Three friends share a studio: a product maker, an illustrator and a marine biologist. Each wants AI training that speaks to their own trade rather than to office work in general. Claude Academy has a separate AI Fluency course for each of them.

The product maker should take "AI Fluency for builders" (9 lessons, 1 quiz, 3 hours), which is about owning the full arc from problem to shipped solution. The illustrator fits "AI Fluency for creative work" (8 lessons, 1 quiz, 5 hours), which covers making intentional, analysis-driven decisions about AI in creative practice while protecting what makes the work one's own. The biologist can take "AI Fluency for Scientists (beta)", a structured program of 40 lessons and 3 hours that is still marked as beta. All three courses are listed at academy.claude.com/all.